**From Dakan and Feller's work to a pK-12 workshop kit**

Prof. Joseph Feller (University College Cork) and Prof. Rick Dakan (Ringling College of Art and Design) are the developers of the AI Fluency Framework. Their framework is the basis for a deck, a facilitator guide and a learner workbook made for sessions with pK-12 educators. Those three pieces are known together as the AI Fluency for pK-12 Train the Trainer kit, available on Claude Academy.